**New to running Claude Code through AWS. What triggers "AWS authentication failed"?**

Two responses produce it: a 403 from your AWS provider, or a 401 from Amazon Bedrock. The message looks like this, with a middle hint that varies by setup:

```text
AWS authentication failed · run /login and select "Claude Platform on AWS · refresh credentials", or run `aws sso login --profile myprofile` in another terminal · if credentials are current, check AWS permissions and model access · API Error: 403 ...
```

The status code at the end tells you which case you have. Don't confuse it with `AWS credentials expired or invalid`, which Claude Code shows for a 401 from Claude Platform on AWS or the Mantle endpoint.